**I restricted a Claude Tag credential to `/v1/data`, so why would it also go to `/v1/data-2`?**

Path prefixes compare leading text, not path segments. In the Claude Tag API (beta, Claude Enterprise organizations only), the entry `/v1/data` in `path_prefixes` matches any path that begins with those characters, and `/v1/data-2` does. Writing `/v1/data/` narrows the match to paths under that folder, but then `/v1/data` itself no longer matches.

The API refuses a prefix that doesn't start with `/`, and it refuses `/` alone. Prefixes also aren't a substitute for the service's own permissions, so restrict what the secret can do at the service as well.